A person who wants to know which eno.vn messages are waiting, or who wants a reply sent to a buyer or seller, is the intended user of one particular skill. That same skill handles negotiation: it can put forward an offer, respond with a counter, or decline, with amounts in VND. It is named chat-and-offers and comes with the Eno.vn plugin for Claude Code.